# How to list changes to five Claude Meetings switches

Claude Meetings lets members of an organization add Claude to their meetings. The Claude Compliance API records changes to its settings, and these steps extract five of them. All five have `current_value` and `previous_value` fields that are boolean or null.

1. Call `GET /v1/compliance/activities` and continue paging until `has_more` is `false`.
2. Pick out the `ClaudeOrganizationSettingsUpdated` activities and read their `updates` arrays.
3. Keep the updates whose `type` is one of the following:
   - `claude_meetings_external_guests_enabled`: whether Claude may join meetings that include people from outside the organization.
   - `claude_meetings_trusted_guests_enabled`: whether trusted guests are allowed. These are outside people whom a member trusts.
   - `claude_meetings_member_connectors_enabled`: whether Claude may use a member's connectors when that member asks during a meeting.
   - `claude_meetings_voice_requests_enabled`: whether members may speak a request to Claude in a meeting for something that needs their connectors.
   - `claude_meetings_auto_join_default_enabled`: whether Auto-join is preselected and offered to members who have not made a choice.
4. Output each change alongside the activity's `created_at`.

In Python, given one parsed settings activity:

```python
SWITCHES = {
    "claude_meetings_external_guests_enabled",
    "claude_meetings_trusted_guests_enabled",
    "claude_meetings_member_connectors_enabled",
    "claude_meetings_voice_requests_enabled",
    "claude_meetings_auto_join_default_enabled",
}

def meeting_changes(activity):
    for update in activity["updates"]:
        if update.get("type") in SWITCHES:
            yield (activity.get("created_at"), update["type"],
                   update.get("previous_value"), update.get("current_value"))
```

The code uses `.get` because `created_at` and both value fields are optional.